**Claude Models on Google Cloud (Google managed) and Priority Tier: deployment steps for Claude Sonnet 5.6**

Claude Models on Google Cloud (Google managed) and Priority Tier each trigger a deployment step in some migrations to Claude Sonnet 5.6. Code that reaches the model through the Google-managed service replaces its regional endpoints. An organization that holds a Priority Tier commitment plans its capacity without Priority Tier. Both steps are conditional, and both are listed only when the starting model is Claude Sonnet 4.6, Claude Sonnet 4.5, Claude Sonnet 4, or Claude Haiku 4.5.